Without 30-day data retention in place, an organization or workspace sees its Claude API requests to Claude Fable 5.2 and Claude Mythos 5.2 fail. This matters most under legacy zero data retention (Legacy ZDR), where the models are off limits unless Anthropic expressly authorizes their use. Such organizations have two courses of action: configure retention for individual workspaces, or contact the Anthropic account team. Claude Fable 5.1 and Claude Mythos 5.1 have the same requirement and, like both 5.2 models, are designated Covered Models.